"Delete during off-peak hours" is the last of six security best practices for Zoom Video SDK BYOS (Bring Your Own Storage), the feature that saves cloud recordings directly to your Amazon S3 bucket. It appears in the BYOS guide of the partner-built Zoom plugin in Anthropic's knowledge-work-plugins repository. The reason the guide gives for timing deletions this way is to avoid incomplete uploads.